The failure rule in Anthropic's October 2026 coding benchmark on Claude Managed Agents covered more than failed tests. A stop by a safety check, a turn refused by the platform's safeguard, or a voiding (the evaluation could not confirm that its safety checks saw every step) each counted against an attempt. Only configurations with Claude Haiku 5.5 subagents had voided attempts: 72 of 2,010 with the delegation prompt, of which one run held 57. Hitting the three-hour limit was a failure with subagents, whereas the single such attempt by Claude Opus 5.5 alone at `medium` was left out.